**Q: We're moving our code from Claude Opus 4.7 to Claude Opus 4.8. Our Priority Tier commitment just follows the new model string, right?**

Don't count on that. On the Claude API, the model version is one of the terms of a Priority Tier commitment, alongside the input tokens per minute, the output tokens per minute, and the duration. A commitment made for Claude Opus 4.7 is a commitment for that version, and Claude Opus 4.8 is a different one, even though both support service tiers.

You can confirm what each request received by reading `usage.service_tier` in the Messages API response, which shows `"priority"` when Priority Tier was assigned. New commitments are no longer sold, so factor this in before switching.